**Inviting someone when every Claude Enterprise seat is taken**

An organization with no available seats can still begin adding a new member, because a seat can be purchased during that process. For example, if a Claude Enterprise organization has all of its seats in use and invites one more person, the inviter is prompted to purchase a seat at that point.